BigQuery already works in Claude Desktop at Noor's nonprofit, which deploys the app on third-party inference. Now the program staff want Claude to help with their calendars and shared files too. Noor assumes she has to create a separate set of Google credentials for each one.

She can reuse what she has. Google's other remote MCP servers take the same **Client ID**, **Client secret**, and **Authorization server** (`["https://accounts.google.com"]`) values as the BigQuery entry.

What differs is the URL and the preparation. The Google Workspace servers are Gmail, Drive, Calendar, Docs, Sheets, Slides, and Chat, and Google's guide at `https://developers.google.com/workspace/guides/configure-mcp-servers` lists each one's URL and prerequisites, such as MCP services and APIs to enable in the Google Cloud project. Noor must also select **Use this client for an AI-powered agent** on the OAuth client, or the Workspace servers refuse Claude's requests.